# Questions and answers on running the agent in the Long-Horizon Coding Agent Demo

The Long-Horizon Coding Agent Demo is the archived repository anthropics/riv2025-long-horizon-coding-agent-demo, built for AWS re:Invent 2025. These answers cover its container image, its build sequence and its labels.

**Which platform is the Docker image built for?**
The image targets `linux/arm64` and is tagged `latest`:

```bash
docker build --platform linux/arm64 -t <ECR_URI>:latest .
docker push <ECR_URI>:latest
```

**Where does `<ECR_URI>` come from, and how does Docker log in?**
Running `make show-config` gives the ECR URI. The login pipes the output of `aws ecr get-login-password` into Docker:

```bash
aws ecr get-login-password --region us-east-1 | docker login --username AWS --password-stdin <ECR_URI>
```

**What starts the agent after an issue is approved?**
The agent builder workflow acquires a lock and invokes AWS Bedrock AgentCore. The Bedrock entrypoint then clones the repository and starts the Claude agent.

**What does the agent do during a build?**
It implements the feature according to the build plan, which is the project's specification. Along the way it takes screenshots and runs tests.

**Which labels do the workflows require?**
Three labels must already exist in the repository. `agent-building` marks an issue that the agent is actively working on, `agent-complete` marks one that it has completed, and `tests-failed` signals that tests failed during the agent build. The last two are created like this:

```bash
gh api repos/OWNER/REPO/labels -f name="agent-complete" -f color="0E8A16" -f description="Agent has completed this issue"
gh api repos/OWNER/REPO/labels -f name="tests-failed" -f color="D93F0B" -f description="Tests failed during agent build"
```